**Why is my skill's `allowed-tools` being ignored in Claude Code?**

*My skill lists `allowed-tools` in its frontmatter, but it has no effect on my work laptop. IT turned on `allowManagedPermissionRulesOnly`. Related?*

Very likely. With that managed setting on, Claude Code v2.1.282 or later disregards `allowed-tools` in skills and `.claude/commands/` files coming from:

- a repository's `.claude/` directory
- `~/.claude/skills/` and `~/.claude/commands/`, skills synced from claude.ai included
- a directory added with `--add-dir`
- plugins declared with a `.claude-plugin` manifest inside `~/.claude/skills/` or the project's `.claude/skills/`

Starting with v2.1.284, the field is also ignored in plugins installed from a marketplace or synced from claude.ai, except those from exempt sources. If your skill comes from one of these places, that explains it.